Sorting a remote session's messages by time can scramble the conversation. Neighboring messages sometimes tie, and a later message occasionally shows a slightly earlier time than the one before it. The order to preserve is the one in the response from the Claude Enterprise Compliance API's remote session messages endpoint. The cause is that each message's time value is a commit timestamp, stored in the `created_at` field.